**Session budgets, pinned inference location and GitHub skill loading in Python**

Setting a budget on a session, pinning the inference location, and having skills load automatically from GitHub were all added to the Anthropic Python SDK on the same day, 2026-08-07, along with support for the advisor tool. A project that wants these features should look for the release that carried them, version 0.121.0.